In-app surveys in Claude Enterprise gather members' feedback on their work with Claude, and admins have two ways to work with the answers. Responses appear on the survey page as they arrive, and admins can also export them to a spreadsheet. Anthropic described this in its October 28, 2026 article announcing that in-app surveys were generally available for Claude Enterprise.